**External plugin sources in Validate Plugin Marketplace Repository**

Validate Plugin Marketplace Repository, a Plugins API endpoint for Claude Enterprise organizations, also handles plugin sources located outside the marketplace being checked. It fetches those from GitHub anonymously, so a private source appears in the report as not found or as needing a GitHub sign-in. Sources hosted anywhere other than GitHub are not fetched during validation; the report notes that such a source will be checked when the marketplace actually synchronizes into claude.ai.